# Linear × Claude Managed Agents: Cookbooks Version and Quickstarts Version Compared

Anthropic's bridge between Linear and Claude Managed Agents (the company's hosted runtime for stateful, tool-using agents) exists in two forms. The older one lived in anthropics/claude-cookbooks, and its last version there is at commit `a97b9a2` in the `managed_agents/linear` directory. The current one is in anthropics/claude-quickstarts. The table sets three of their differences side by side.

| | claude-cookbooks (old) | claude-quickstarts (current) |
|---|---|---|
| Anthropic webhook route | `/cma-webhook` | `/managed-agents/webhook` |
| Configuration file | `.env.local` | `.env` |
| Who can install the agent | Any Linear workspace that could reach the server | The first workspace to install, plus those listed in `LINEAR_ALLOWED_ORG_IDS` |

**Webhook route.** This change reaches outside the codebase, because the endpoint URL is also set in the Claude Console. Someone who registered the old `/cma-webhook` route has to update that URL under Claude Console → Manage → Webhooks.

**Configuration.** Where the cookbooks code read `.env.local`, the quickstarts code reads `.env`.

**Installation.** The old version was open: reaching the server was enough for a Linear workspace to install the agent. The quickstarts version introduces ownership, and the bridge belongs to whichever workspace installs the agent first. An install from any other workspace is refused unless that workspace appears in `LINEAR_ALLOWED_ORG_IDS`.

To see how the earlier code handled any of these, read claude-cookbooks at `a97b9a2`.